`event.stop_reason.type` on a `session.status_idle` event tells a Claude Managed Agents loop whether to continue. The value `requires_action` means the session is waiting on the client, so streaming goes on; any other value ends the loop. `session.status_terminated` ends it too. In TypeScript, a labeled `break` exits the `for await` from inside the `switch`.

```typescript
const stream = await client.beta.sessions.events.stream(session.id);
loop: for await (const event of stream) {
  switch (event.type) {
    case "session.status_idle":
      if (event.stop_reason.type !== "requires_action") break loop;
      break;
    case "session.status_terminated":
      break loop;
  }
}
```